**I keep second-guessing the key name in PHP. When I point a Claude message at an uploaded document, is it `file_id`, `fileId`, or something else?**

The Anthropic PHP SDK spells it `fileID`, with both letters of "ID" capitalized. It sits in the `source` of a `document` content block, and its value is the `id` of the object that `$client->files->upload()` returned from the Files API. Your instruction goes next to it in a `text` block within the same user turn:

```php
$message = $client->messages->create(
    model: 'claude-opus-5-6',
    maxTokens: 1024,
    messages: [['role' => 'user', 'content' => [
        ['type' => 'document', 'source' => ['type' => 'file', 'fileID' => $file->id]],
        ['type' => 'text', 'text' => 'Summarize this document.'],
    ]]],
);
```

The source's `type` is `'file'`. The Files API needs no beta header with SDK 0.43.0 or later.